After an hour reading Anthropic's retention terms, the developer of a real-estate listing writer still can't match them to her setup. Her service reaches Claude through Claude Models on Google Cloud (Google managed), with a second deployment on Amazon Bedrock, and she wants to learn what happens to the text she sends.

She is reading the wrong company's policies. On both of those platforms the cloud provider is the data processor, and Anthropic is not. The equivalent controls for retention and compliance are described in each platform's own data retention and compliance policies: Google Cloud's for the Google-managed deployment and Amazon Bedrock's for the other.

Similar names cause the mix-up, so she should confirm which offering she uses. Claude Models on Google Cloud (Anthropic managed) and Claude Platform on AWS both have Anthropic as data processor and follow the first-party Claude API's retention policy.